**I assumed the EFS bucket's region was purely a preference, with no money attached. Am I wrong?**

It can affect your bill. For Enterprise Frontier Safeguards (EFS, in beta on Claude Platform), Anthropic reads and writes your bucket from its own regions, which can change your network transfer costs. Your cloud provider bills those costs to you, along with storage, reads, writes and key operations.

The choice isn't fully open either: the region has to be a supported one, whether the bucket is on Amazon S3 or Google Cloud Storage. Pick both the cloud account and the region before you start setup. On Amazon S3, Anthropic recommends `us-east-1`.